Monthly spend on the code-fixing assistant at a language-learning app has outgrown its allowance, though nobody complains about the patches. The assistant calls Claude Opus 5.5 at `high`, and the developer wants it cheaper without changing models.

Lowering effort, the setting that exchanges intelligence for cost, fits this case. Anthropic measured the tradeoff on its SWE-bench Pro subset in runs of September 19 to 20, 2026, averaging two runs per level. Against `high`, Claude Opus 5.5 scored about 2.5 points lower at `medium`, its default, for about 70% of the cost per task. At `low` it scored about 8 points lower for about a third of the cost.

The developer can replay recent tickets at `medium`, then at `low`, and keep the cheapest level with acceptable patches. SWE-bench Pro is public, so the app's own results should decide.